During code review at a cybersecurity startup, someone objects: if Anthropic's server hands over the proof that its own records are intact, why should the team believe it?

The Access Transparency transparency log, in beta on the Compliance API, does not ask for that trust. Its `GET /inclusion` and `GET /consistency` endpoints are conveniences. The first returns proof that an event is present, and the second returns proof that the log only grew since a saved checkpoint. The client takes the hashes they return and verifies them against a checkpoint, the signed statement committing to the log's contents.

A team can also compute every proof itself from tiles, which are groups of Merkle hashes served at `GET /tile/{level}/{index}`. Checkpoints, tiles and entry bundles follow the open C2SP tlog-tiles wire format exactly, so tooling built for that standard can parse checkpoints, tiles and proofs.